The narrator of an interactive mystery game must switch to shorter replies once the final act starts. Its developer worries that an instruction added late will carry less weight than the system prompt, so the code rewrites `system` at that point, and Claude Fable 5.2 loses its reasoning about the clues.

A mid-conversation `role: "system"` message on the Claude API removes the trade-off. It has system-prompt authority, so the change is as strong as a re-rendered prompt. It also suits preserved thinking, the check that matches each `thinking` block to the conversation that produced it: the message joins the record that later blocks are checked against and invalidates no earlier block.

```json
{"role": "system", "content": "Final act: keep each reply to three sentences."}
```

Append it after a user message, persist it with the transcript, and replay it on later requests.